When a regulator asks about a launch, the template in Anthropic's product-legal plugin routes the matter to the general counsel (GC) immediately. The GC is also the destination for patterns the company usually blocks. An issue the risk calibration table has not covered takes a two-step path: product counsel first, and the GC if the answer remains unclear. The cold-start-interview skill writes these three routes into the practice profile's Escalation table.